The gap inventory is a Step 1 artifact of the Claude Code Migration Kit, produced with `prompts/02` and `templates/inventory.tsv`. It is one flat table listing every site where the target language demands something that the old language let programmers keep in their heads. Examples include ownership, lifetimes, nullability and interface contracts. Implementers grep the table, and nobody reads it from top to bottom.